Two charts in an initiation report built with Anthropic's financial-services repository rely on data from outside the company research, financial model and valuation work. Chart 01 needs a history of stock prices, for which Yahoo Finance and Bloomberg are named as example sources. Chart 34 needs valuation multiples over past periods. Access to this external market data is a listed prerequisite of Task 4, the chart generation step of the initiating-coverage skill.